A spreadsheet copilot ships with a large catalog of tools, most never used in a given chat. The team tweaks tool descriptions often and asks which edits are safe for conversations in progress on Claude models with preserved thinking.

The answer turns on `defer_loading: true` in the Claude API. A tool with that setting stays out of Claude's context, and out of the prefix check that tests whether content before a thinking block has changed. It stays out until a message or a tool search result refers to it.

Up to that moment, the team can add, update or remove the deferred tool, and none of it counts as a change. Once the tool has been referred to, the same edits do count and can invalidate later thinking. Switching `defer_loading` on or off also counts as changing `tools`.